**Are the SDK's built-in headers protected from my custom ones? I assumed a differently capitalised name couldn't touch them.**

That assumption doesn't hold in the `anthropic` Python SDK 1.x. Headers the SDK sets itself take part in the same case-insensitive merge as your own. When a later entry has the same name in any casing, it replaces the SDK's header instead of being sent next to it. That applies whether the entry comes from `default_headers`, `extra_headers`, `with_options(default_headers=...)` or `ANTHROPIC_CUSTOM_HEADERS`.

Removal follows the same matching: `omit` drops a header by name regardless of upper or lower case. For deliberate overrides this is convenient, since you needn't match the SDK's capitalisation. It also means a custom header whose name coincides with a built-in one will displace it.